Pavel's company has its own script for producing isolated working copies of a project, and the plain git approach does not suit its layout. He wants Claude Code to use that script whenever it needs a separate copy, and to clean up the same way.

The `WorktreeCreate` and `WorktreeRemove` hook events allow this. Hooks are user-defined handlers that Claude Code runs automatically at lifecycle points. `WorktreeCreate` fires when a worktree is being created via `--worktree`, via `isolation: "worktree"`, or for a background session. A hook on it replaces the default git behavior, so Pavel's script has to do the creation itself and is not merely told about it.

`WorktreeRemove` fires when a worktree that a `WorktreeCreate` hook created is being removed. He puts his teardown script there, paired with the creation hook.